The workspace picker in the Claude Console sidebar determines where a new MCP tunnel lives. MCP tunnels are a Claude Platform research preview that links Claude to private MCP servers, and each tunnel belongs to one workspace. The order of steps is to open the MCP tunnels page, select the workspace in the picker, click **New tunnel**, and give the tunnel a name. These steps require a Console role that can manage MCP tunnels.